An IT support lead keeps a wiki of fixes for her engineering department. Two tickets arrive the same week quoting identical text from Claude Code:

```
Error: Workspace not trusted
```

One engineer saw it while starting Remote Control. The other saw it after typing `claude ultrareview`. She nearly closes the second ticket as misfiled, because her wiki ties the message only to Remote Control.

Both reports are valid. Claude Code can show `Error: Workspace not trusted` in either situation, when Remote Control starts and when `claude ultrareview` runs. Since the wording doesn't reveal which action triggered it, she updates the wiki entry to list both cases and adds a question to the ticket form asking which command the person ran.